Language tutoring sessions in Amara's app run for dozens of turns, and each request to the Claude API carries the whole exchange so far. She assumes that reusing Claude's earlier work would mean tagging every learner message and every reply one by one.

A single marker is enough. Prompt caching works across multiple messages and message types: a cache breakpoint placed in a later message includes all previous messages, whether user, assistant or other, in the cached content. Amara writes the latest user message as a text block and adds:

```json
"cache_control": {"type": "ephemeral"}
```

In a conversation of a user message, an assistant reply and a second user message, a breakpoint on the last one covers all three. This caches a conversation's entire context up to that point, and follow-up requests read it if those messages are resent identically.